# Chat and agentic work in unified Claude

Unified Claude is the experience that joins chat and Claude Cowork on web, desktop, and mobile. Before it, a member of a Claude Enterprise organization had to pick one of the two before beginning to work with Claude. Unified Claude removes that choice, and a single conversation can hold both kinds of work.

**Chat** is the familiar exchange. The member asks something, Claude answers, and the member decides on the next step. Picture someone in finance who has already calculated the quarter's variances. They share those numbers and ask Claude for help drafting a summary. The member did the analysis, and Claude helps with the wording.

**Agentic work** is different. Here Claude runs code or works with files and hands back finished work for the member to review. If the same person points Claude to the quarter's budget and actuals, Claude performs the variance analysis itself and writes up the findings as a one-page memo.

The two modes share a starting point. Every unified Claude conversation begins in the same place and shifts into agentic work once the task calls for it. A member can open with a question and later hand Claude the files without leaving the conversation.

For the people who manage a Claude Enterprise budget, this changes what is being planned for. Chat and Cowork are no longer separate entry points, so the organization budgets for one mix of chat and agentic work. The proportions of that mix come from the tasks that members bring to Claude.